You can open a repository whose settings turn on a Claude Code plugin and still find no copy of that plugin on your machine. For plugins from an external source, an npm package or a GitHub repository for example, the download happens only once you run the install yourself. The entry that switched the plugin on lives in the project's `.claude/settings.json`, which enables plugins for all who open the repository but doesn't install them.